**Stopping the Claude Code GitHub Action from firing on `@claude review`**

*We run both Claude Code Review and the Claude Code GitHub Action in interactive mode. Is changing `trigger_phrase` all I need to keep them apart?*

It's the first of two changes. With its default `@claude` trigger phrase, the Action starts whenever someone comments `@claude review` for Code Review. To keep the two apart:

1. Set the Action's `trigger_phrase` input to a different phrase.
2. Replace each `@claude` in your workflow's `if` condition with that new phrase, so the Action starts on it instead.

Make both edits together and use the same phrase in each place. You keep requesting Code Review with `@claude review`, and you call the Action with the new phrase.